**Q: I assume the Monte Carlo plugin for Claude is read-only when it comes to alerts. Correct?**

No, the tool list points the other way. The Monte Carlo MCP server, the integration behind Monte Carlo's entry in the Claude marketplace, has four alert tools:

- getAlerts
- updateAlert
- setAlertOwner
- createOrUpdateAlertComment

Only getAlerts is named as a retrieval tool. Going by their names, the remaining three make changes: updateAlert updates an alert, setAlertOwner sets its owner, and createOrUpdateAlertComment adds a comment or revises an existing one. The listing's summary mentions querying alerts, but the tools it enumerates for this data & AI observability server also cover acting on them.